Through the Managed Agents API, developers reach dynamic workflows, the Claude Managed Agents feature that lets an agent write a program for running many agents and start runs of it. Three platforms offer this access:

- Claude API
- Claude Platform on AWS
- Claude Models on Google Cloud (Anthropic managed)

The status is beta on each of the three, and the model coverage is all models.